**Adding project instructions in Claude**

Project instructions tell Claude how to behave across all conversations in a project, the self-contained workspace that groups chats, documents and directions. To write them, click "Add" or "+" next to "Instructions," which opens the instructions panel. Enter the text and click "Save instructions." Once saved, they apply to every chat in that project. They work alongside any user preferences the person has set.